Vanguard has an integration with Claude, which it described in a statement on Anthropic's Claude for Financial Advisors page. The firm said the integration "expands access to Vanguard investment solutions, freeing up advisors' time to deliver more personalized service." It also stated that it is committed to helping advisors spend more time with clients and less time navigating complexity.